Waiting on a release schedule, missing a beta feature, or wanting a managed place to execute code can each lead a team on Amazon Bedrock to consider migrating. The alternative on AWS typically delivers new Claude models and features on the same day, and it opens more Claude API betas through the `anthropic-beta` header, though its feature limitations apply to both points. It also includes code execution inside a sandbox that Anthropic manages. That alternative is Claude Platform on AWS.